**Q: How much should price weigh when picking a grader? My Claude coding agent needs scoring on whether tests pass and on whether its changes are readable.**

Choose the cheapest method that genuinely measures what you care about, and decide property by property. Whether tests pass suits a programmatic check, which is deterministic and free: run each case in a disposable workspace and check the end state the agent left behind.

Readability is different, because it needs judgment. Cost shouldn't push you toward a programmatic check for a property like that, since a free check that measures the wrong thing isn't a saving. Reserve a judge, a grader that reads the output and assesses it, for taste dimensions a check can't see, such as readability, minimality and the PR description.